**What `read_page` returns**

`read_page` lists a page's elements for Claude's browser use tool (`browser_toolset_20260801`), and every listed element carries a reference tag that later calls can cite:

```text
link "Documentation" [ref_1]
link "Pricing" [ref_5]
```

On a large page the read can be limited to a focused subtree in either of two ways. One is to pass `filter: "interactive"`. The other is to set the member's `ref` parameter to the reference of a container element.